**`sandbox_egress_restricted` (Claude API, Archive Workspace)**

`sandbox_egress_restricted` is an error code that the Archive Workspace endpoint of the Claude API can return. It comes with HTTP status 403. A caller of `POST /v1/organizations/workspaces/{workspace_id}/archive` finds the code in the response body as the value of `error.details.error_code`. It is one of two endpoint-specific codes, the other being `storage_attached_during_archive`, which uses HTTP status 409.